Sixteen operations versus one: that is the gap between two similarly named Zoom Phone API tags in the reference file of the partner-built Zoom plugin (anthropics/knowledge-work-plugins). The 16 sit under `/phone/shared_line_groups` and deal with groups, members, phone numbers and policies; they make up the Shared Line Group tag. The single operation is `GET /phone/shared_line_appearances`, with operation ID `listSharedLineAppearances`, and it is the only entry under Shared Line Appearance.